The reorder target in the inventory-planner skill of Anthropic's small-business plugin is the number of units an item should be stocked up to. It covers 60 days of selling plus the vendor's lead time:

```
target    = (60 + lead_time_days) × sizing_velocity
```

`sizing_velocity` is the 28-day daily sales rate. The skill's reference adds the lead time because stock has to last from the day it lands until the next order lands. It warns that a flat 60-day target leaves the business short by the length of the lead time on every single cycle.